`countTokens` lives on `client.messages` in the Anthropic TypeScript SDK. It takes one object holding `model` and `messages`, is awaited, and resolves to a result whose `.input_tokens` field contains the Claude token count. The method name is camelCase while the field name uses an underscore. Here `client` is an Anthropic SDK client, and `model` should be the ID used for inference, since counts are model-specific.

```typescript
const model = "claude-opus-5-6";
const messages = [{ role: "user", content: "Draft a short release summary." }];
const resp = await client.messages.countTokens({ model, messages });
console.log(resp.input_tokens);
```